**Briefing: Outreach and Pipeline Work Through the Apollo.io Connector for Claude**

**Scope.** This briefing covers what the Apollo.io connector for Claude does once leads have been found, according to its Claude marketplace listing: running email sequences and keeping the sales pipeline moving. A sequence is a series of outreach emails organized in steps, and the pipeline is the set of deals in progress.

**Pipeline tasks.** Users can create deals and search them, log phone calls, and manage tasks.

**New sequences.** The connector drafts email sequences that are personalized and have multiple steps. It then creates them in Apollo so that the user can review them.

**Existing sequences.** Contacts can be added to sequences that already exist in Apollo, and the listing ties that action to the user's confirmation.

**Two points of user involvement.** The listing describes the user's role differently in the two cases. Review applies to a sequence that the connector has drafted and created, and confirmation applies to placing contacts in an existing sequence.

**Reporting.** Three measures are tracked for each sequence: emails sent, opens, and replies.

**Related tools.** Five listed tools concern contacts, sequence membership, and email accounts. The contact tools are `apollo_create_contacts` and `apollo_update_contacts`. Sequence membership has a pair that works in opposite directions, `apollo_add_contacts_to_sequence` and `apollo_remove_contacts_from_sequence`. The email account tool is `apollo_list_email_accounts`.